# Reading the startup log after adding an Azure file store to self-hosted Claude Managed Agents

An operator who runs self-hosted Claude Managed Agents on Kubernetes wants proof that the Files API, a preview feature, has somewhere to keep file contents. That place is the file store, and here it is Azure Blob Storage. The server's workload identity has been given the Storage Blob Data Contributor role, and the server values file now names an account and a container:

```yaml
server:
  resources:
    requests: {memory: 2560Mi}
    limits: {memory: 7Gi}
  config:
    files:
      store:
        backend: azure
        azure: {account: acmecmafiles, container: files}
```

The `resources` lines belong to the same change. The Files API needs 1 GiB more memory, and `2560Mi` and `7Gi` are the results when the starting point is the chart's default memory.

Every server tests the store as it starts by writing an object, reading it and deleting it. Once the values change is applied, this command prints the outcome:

```bash
kubectl -n cma-server logs -l anthropic.com/role=server --tail=-1 | grep 'file store'
```

Three results are possible.

| Output | Meaning | Next step |
|---|---|---|
| `the file store works: the server wrote, read and deleted an object` | The store is ready. | The store check is complete. |
| `the file store failed its check` | The test did not pass. | Read the `error` field on that same line, which gives the cause. |
| Neither line | There is no test result to read. | Read the logs to find out whether the server started. |

An empty result is not a pass. Only the first line shows that the Azure container accepted a write, a read and a delete from the server.